The tool list of Zendesk MCP Bridge, the Claude plugin for Zendesk Support workflows, has four tools for chats and Talk, each prefixed `C_zendesk-public-api_`. Two names refer to chats (getting a chat and listing chats), and two refer to Talk (the account overview and the current queue activity).

```
C_zendesk-public-api_get_chat
C_zendesk-public-api_list_chats
C_zendesk-public-api_get_talk_account_overview
C_zendesk-public-api_get_talk_current_queue_activity
```